**`after_id` and `before_id` on Get chat messages**

`after_id` and `before_id` are the optional pagination cursors of the Claude Compliance API's Get chat messages endpoint. `after_id` retrieves the next page and takes the `last_id` value from the most recent response. `before_id` retrieves the previous page and takes that response's `first_id`. Clients should treat both as opaque strings and not parse or interpret them, since the format may change without notice.

```
GET /v1/compliance/apps/chats/{claude_chat_id}/messages?after_id=<last_id>
GET /v1/compliance/apps/chats/{claude_chat_id}/messages?before_id=<first_id>
```